Clicking around the AWS Console for twenty minutes has not shown a ski resort's developer where to agree to the conditions of a beta for the internal lift-maintenance assistant on Claude Platform on AWS.

The terms for Enterprise Frontier Safeguards (EFS), in beta, are accepted from the Claude Console. Open the Programs page at `platform.claude.com/settings/programs` and click **Accept terms** on the **Enterprise Frontier Safeguards** card. If that button is missing, click **Open Verification Portal** on the same page, then click **Accept terms** in the Verification Portal. The portal can ask for confirmation of the program requirements first. None of this is needed if the Anthropic account team has already given the organization access. Accepting turns on the Compliance API for the organization and other eligible linked ones, and access also needs Anthropic's record that the organization doesn't process protected health information.